What looks like a card-decline incident is sometimes a regression from the shop's own code. The usual sign is gateway 5xx errors appearing among the declines when a checkout deploy falls in the same window, and the incident then moves to the deploy-rollout class. A second self-inflicted cause is an over-matching risk rule, suggested when risk rejections jump around a rule change and answered by proposing a rollback of that rule. Anthropic's oncall-kit repository lists both in the correlation table of its fictional card-declines triage reference.